Getting a first user message to an agent in Claude Managed Agents (beta) is easiest to trace backward. The message is an event, and events are posted to a session. The session, in turn, requires an agent that was created beforehand. So the chain begins with a saved agent configuration. Run forward, the sequence is CreateAgent (`POST /v1/agents`), then CreateSession (`POST /v1/sessions`), then SendEvents (`POST /v1/sessions/{session_id}/events`). In the Python and TypeScript SDKs these are `client.beta.agents.create`, `client.beta.sessions.create` and `client.beta.sessions.events.send`.